**`PreSkillShellCommand` hook event (Claude Code)**

`PreSkillShellCommand` is a Claude Code hook event, available in v2.1.332 or later, that runs before an injected command. An injected command is a shell command that executes while a skill, or a command such as `/security-review`, is loading. In a skill's file, injected commands are written inline as `` !`<command>` `` or placed in a ` ```! ` block.